**The `notebook-review` command in the Claude Cookbooks repository**

Anthropic's GitHub repository anthropics/claude-cookbooks holds the Claude Cookbooks, code and guides designed to help developers build with Claude. Among its files is `.claude/commands/notebook-review.md`, a Markdown file that defines a command for Claude. The file has two parts: a frontmatter block of settings between `---` lines, and a body of written instructions.

The frontmatter reads:

```
---
allowed-tools: Bash(gh pr comment:*),Bash(gh pr diff:*),Bash(gh pr view:*),Bash(echo:*),Read,Glob,Grep,WebFetch
description: Comprehensive review of Jupyter notebooks and Python scripts
---
```

The `description` field states the command's purpose. In the body, the matching instruction directs Claude to review the specified Jupyter notebooks and Python scripts, and to do so using the Notebook review skill.

The `allowed-tools` field lists the tools that the command permits, eight entries in all. Four are Bash patterns: `Bash(gh pr comment:*)`, `Bash(gh pr diff:*)`, `Bash(gh pr view:*)` and `Bash(echo:*)`. The remaining four are `Read`, `Glob`, `Grep` and `WebFetch`.

Scope is fixed separately, in the first line of the body, which is marked **IMPORTANT**: "Only review the files explicitly listed in the prompt above. Do not search for or review additional files." `Glob` and `Grep` appear among the permitted tools, yet the instruction still confines the review to the files named in the prompt and rules out looking for others to review.